A manufacturer's ticketing integration opens a ticket whenever an employee asks for a higher Claude spending cap, and it saves the request's ID on the ticket. To refresh one ticket, the current code pages through all requests until it finds a match.

A direct lookup exists in the Spend Limits API. `GET /v1/organizations/spend_limit_increase_requests/{id}` returns a single spend limit increase request, the record created when a member clicks **Request more usage** in claude.ai. The Python SDK version:

```python
client = anthropic.Anthropic()

increase_request = client.beta.organization.spend_limits.increase_requests.retrieve(
    "slir_01AbCdEfGhIjKlMnOpQrSt"
)
print(f"status: {increase_request.status}")
```

The status is `pending`, `approved`, or `denied`. The last two are terminal, so the integration can close the ticket on either. The lookup is available to Claude Enterprise organizations only and uses an Enterprise Admin API key with the `read:spend_limits` scope.